**I approved my Claude Code workflow at launch, so why am I getting permission prompts halfway through a long run?**

The launch approval starts the run, but the agents inside it still follow your permission rules. A dynamic workflow is a script that spawns many subagents, and those subagents use the rules you've configured. Claude Code picks their permission mode by its rules for which mode a subagent runs in.

To avoid prompts on a long run, work out which tools the agents will need and add them to your allow rules before you start the workflow. Doing this up front matters for jobs like a codebase-wide bug sweep or a migration of hundreds of files.